**Q: Possible verdicts at the end of an aia-generation assessment?**

There are four. Section 9, Recommendation, of the default AI impact assessment template in the aia-generation skill (ai-governance-legal plugin, anthropics/claude-for-legal) gives one of APPROVED, APPROVED WITH CONDITIONS, CHANGES REQUIRED or NOT APPROVED.

Any conditions follow as a checklist, each one a specific action to take before deployment with an owner and a deadline. The template then states whether a privacy review is required. If it is, the instruction is to run this command, provided that its plugin is installed:

```
/privacy-legal:pia-generation
```

The Recommendation closes with a sign-off line for a name and date.